**Passing along a message the user typed while Claude was running tools**

*Our users often type a follow-up while the agent is mid-task. How do I get it to Claude without starting the turn over?*

In the Messages API, append a `role: "system"` message straight after the `user` message that returns the `tool_result` blocks, ahead of Claude's next turn. On a supporting model such as Claude Opus 5.6, it looks like this:

```json
{
  "role": "system",
  "content": "The user sent the following message while you were working: also update the changelog before you finish."
}
```

Claude Sonnet 5.5 and Claude Haiku 5.5 are the exceptions, as they might treat that message as untrusted and ignore it. For those two, add the user's words as a `text` block after the final `tool_result` in the same `user` message.